Claude Sonnet 5.5 has the model ID `claude-sonnet-5-5` and launched on September 28, 2026. It is offered on five platforms:

- the Claude API
- Claude in Amazon Bedrock
- Claude Platform on AWS
- Claude Models on Google Cloud (Google managed)
- Claude in Microsoft Foundry